Fatima's analyst agent researches four suppliers by handing each to a helper, but the helpers run one after another and the report takes a long time. She has been looking for a configuration option that makes them work at the same time.

In Anthropic's Agent SDK for Python, running these helpers (sub-agents) in parallel is prompt-driven, not code-driven. The model spawns a sub-agent by calling the `Task` tool, and if it emits multiple `Task` calls in a single turn, the SDK runs them in parallel. The change therefore belongs in the system prompt of the orchestrator, the main agent that delegates the work. Anthropic's Agent SDK workshop offers this wording:

```
When researching multiple topics, spawn a separate researcher for each in the same turn — don't wait for one to finish before starting the next.
```